A Compliance Access Key, carrying the relevant scope, unlocks the content side of Anthropic's Compliance API. With it you can read chat content, files, and project attachments; delete chats, files, and projects on demand; list the sessions that users run in Claude apps and agents such as Cowork and Claude Code; and retrieve the transcripts of those sessions. An Admin API key can read the Activity Feed but does not cover these operations. The content endpoints serve Claude Enterprise data only.